**Reading a shell command before Claude Code runs it**

To see the exact shell command Claude is about to run, such as `npm test`, a `PreToolUse` hook reads the string `tool_input.command`. An explanation like `"Run test suite"` may accompany it in the optional `description`. The time limit, when given, is a number of milliseconds in `timeout`; Claude Code lowers an oversized value to the maximum instead of refusing it. The boolean `run_in_background` tells whether the command runs in the background. Together these four fields make up the input of Claude Code's `Bash` tool.